**Timeline: plan mode and mode selection in Claude Code, 2.0.17 to 2.0.34**

Plan mode is one of the modes a Claude Code session can be in. These releases of Anthropic's coding tool changed how it works and how users move between modes.

**2.0.17.** Haiku 4.5 joined the model selector with a division of labor: Sonnet was used automatically in plan mode and Haiku for execution, which made SonnetPlan the default. Bedrock and Vertex, the third-party providers, were not yet upgraded automatically, and setting `ANTHROPIC_DEFAULT_HAIKU_MODEL` was the manual route.

**2.0.21.** An interactive question tool was added, and Claude began asking users questions more often in plan mode. Pro users gained Haiku 4.5 as a model option. Tool responses also gained support for the MCP `structuredContent` field.

**2.0.28.** Plan mode received its own Plan subagent. In the same release, Claude became able to resume subagents when it chose to and to pick its subagents' model dynamically.

**2.0.31.** On Windows, the native installation adopted shift+tab as the shortcut for mode switching in place of alt+m. This version also brought Web Search to supported models on Vertex, and it listed the VS Code `respectGitIgnore` configuration, which defaults to true and concerns including .gitignored files in file searches.

**2.0.34.** The VS Code extension added a setting that configures the initial permission mode for new conversations. File path suggestions became faster through a native Rust-based fuzzy finder.